Before a pairing session, a mentor named Olu wants his junior developer to think through the decisions she will face when they set up their first Claude agent project, so they don't stall halfway.

They plan to use `/new-sdk-app`, the interactive command in the Agent SDK Development Plugin that creates a Claude Agent SDK application. It asks about five things:

1. Language: TypeScript or Python.
2. Project name, only if one was not provided with the command.
3. Agent type: coding, business or custom.
4. Starting point: minimal, basic or a specific example.
5. Tooling preferences: npm/yarn/pnpm or pip/poetry.

For a code review agent, the answers could be TypeScript as the language, a coding agent as the type, and a basic agent with common features as the starting point. Olu's junior can prepare an answer to each question in advance.